**Consultant's intake questions for a client who wants "Claude analytics"**

Four questions settle which Anthropic API a reporting project should use.

**Which Claude product does the client manage?** An organization that uses the Claude Platform gets its product analytics from the Claude Code Analytics API, which reports daily Claude Code productivity metrics. A Claude Enterprise organization uses the Claude Enterprise Analytics API, which reports engagement, adoption, and cost data across Claude products. Finding both under the Admin API reference does not make them one API. A client with both products can provision a key for each and read each product's data from its own API.

**For a Claude Console client: is Admin API access in place?** It is a precondition for the Claude Code Analytics API. The API itself adds no line to the budget, as it is free for Claude Console organizations on the Claude API.

**For a Claude Enterprise client: is the plan usage-based or seat-based?** Engagement and adoption data does not depend on the answer, because all Enterprise plans include it. The cost and usage endpoints of the Claude Enterprise Analytics API do depend on it. They give token usage and cost over time, per user and for the organization, on usage-based plans, whereas a seat-based plan sees only usage credits reflected there.

**Is product analytics really the goal?** Some clients say "analytics" and mean token usage and cost. That is the job of the Usage and Cost Analytics API, open to Claude Console and Claude Enterprise organizations both. Others mean governance and auditing. Individual user actions, raw activity events, and conversation content come from the Compliance API.